**Before go-live I'm auditing defaults on our self-hosted Claude Managed Agents install. Is anything switched on out of the box that deserves a closer look?**

Put dynamic workflows on your list. They are on by default, and they are the feature through which agents write scripts that execute in your server's own process. Those scripts run outside any sandbox, so the containers, pods, or VMs that hold your workers do not contain them.

This is a different path from the agent's shell and file tools, which workers run in your sandboxes and which the server never runs. Since you host and secure the server (`cma-server`) yourself, review how workflows run on your server as part of the audit.